**We turned off personal environments for Claude Code, so everything now runs in our shared environments. Correct?**

Not everything. When an Owner on a Team or Enterprise plan turns off personal environments, new cloud sessions, runs of cloud scheduled tasks, and project threads can no longer start in an environment that belongs to one person. Three cases can still run outside your shared environments, though:

* Code Review
* Cowork
* Projects with no environment selected

These can still run in built-in environments that Anthropic manages, instead of your shared ones. Take them into account when you work out what the limits on your shared environments cover. For projects, the exception applies only where no environment is selected.